**Archiving one thread of a Managed Agents session**

To archive an individual execution thread in a Managed Agents session, you need two string identifiers: the session's ID and the thread's ID. Both go into the URL path, the session first and the thread second, followed by `/archive`, and the HTTP method is POST.

```
POST /v1/sessions/{session_id}/threads/{thread_id}/archive
```

In the Claude API this operation is named Archive Session Thread, and it belongs to the beta sessions endpoints.